**Was the tool called, and do the arguments fit?**

These are separate questions on the Claude Messages API. On Claude Sonnet 5.6, which rejects forced calls, you send `tool_choice` type `auto` and instruct the model in the prompt, yet it might reply without the tool. Only a `tool_use` block in the response shows that a call was made, so your code should look for one. For the arguments, one field in the tool definition makes every completed call match `input_schema`. That feature is strict tool use, enabled with `"strict": true`.

```json
{
  "name": "get_weather",
  "description": "Get the current weather for a location.",
  "strict": true,
  "input_schema": {
    "type": "object",
    "properties": { "location": { "type": "string" } },
    "required": ["location"],
    "additionalProperties": false
  }
}
```